Advance sign-up was needed for office hours, which ran all day alongside demos at Anthropic's London event on 20 May 2026. After check-in and breakfast, the first session on the schedule was a community general session on the Founder stage from Anthropic's Head of Claude Code, Boris Cherny, and the last item was a closing reception. That was the shape of the day at Code with Claude London: Extended.